**Which Java client settings have a default value?**

Of the credential and base URL settings in the Anthropic Java SDK, only the base URL comes preset, with the value `"https://api.anthropic.com"`. You can override it in code through `baseUrl()`, with the system property `anthropic.baseUrl`, or with the environment variable `ANTHROPIC_BASE_URL`. Neither credential setting starts with a value. An API key arrives through `apiKey()`, `anthropic.apiKey` or `ANTHROPIC_API_KEY`, while an access token arrives through `authToken()`, `anthropic.authToken` or `ANTHROPIC_AUTH_TOKEN`.

```java
AnthropicClient client = AnthropicOkHttpClient.builder()
    .apiKey("my-anthropic-api-key")
    .build();
```

This client keeps the default base URL.